A pooled group budget is a beta feature of Claude Enterprise plans that gives a group one shared monthly amount. All members of the group draw from that amount, and it applies on top of each user's own monthly spend limit. It is different from a group spend limit, which applies to each member separately and gives every member the same monthly limit. The pooled budget adds a single total for the whole group.